**What does "applying a change" actually cover for an MCP tunnel in Claude Enterprise? Is it a Kubernetes-only thing?**

It isn't limited to Kubernetes. Applying a change means taking edited values or config files and rolling them out to a tunnel stack that is already running, with as few interrupted calls as possible.

Four deployment methods are covered, and each has its own place for edits:

- **Helm:** edit `values.yaml` and run `helm upgrade`.
- **Argo CD:** edit the values in the Application and start a manual sync.
- **`kubectl apply`, including Kustomize:** edit `values.yaml`, render the chart, and deploy the rendered output.
- **Docker Compose:** edit the files in `config/` and create the proxy and tunnel client containers again together.

The first three target Kubernetes. Docker Compose is the option for a host that runs the containers directly.